# Code Review: A Malformed MCP `tools/call` Payload

A pull request adds tool invocation to a Model Context Protocol (MCP) client that targets specification version 2026-07-28. It builds the `params` of a `tools/call` request like this, which is incorrect:

```json
{
  "name": "build_simulation",
  "arguments": {
    "city": "Micropolis",
    "progressToken": "oivaizmir"
  }
}
```

**Comment 1: `_meta` is missing.** The type of `params` is `CallToolRequestParams`, and it has two required fields: `name`, a string naming the tool, and `_meta`, a `RequestMetaObject`. The others are optional: `arguments`, `inputResponses` (an `InputResponses`) and `requestState` (a string). Reading only the fields that the type adds itself, `name` and `arguments`, hides the requirement, because `_meta`, `inputResponses` and `requestState` are inherited from `InputResponseRequestParams`.

**Comment 2: the progress token is in the wrong place.** `arguments` is an object with string keys and values of any type, and it holds the arguments for the tool call. `progressToken` goes in `params._meta`, beside the protocol version, client info and client capabilities keys.

Corrected `params`:

```json
{
  "_meta": {
    "io.modelcontextprotocol/protocolVersion": "2026-07-28",
    "io.modelcontextprotocol/clientInfo": {
      "name": "ExampleClient",
      "version": "1.0.0"
    },
    "io.modelcontextprotocol/clientCapabilities": {},
    "progressToken": "oivaizmir"
  },
  "name": "build_simulation",
  "arguments": {
    "city": "Micropolis"
  }
}
```

**Comment 3: add a whole-message fixture.** The tests check `params` alone. A complete request with no progress token, calling `get_weather` for New York, would also cover the JSON-RPC envelope:

```json
{"jsonrpc": "2.0", "id": "call-tool-example", "method": "tools/call", "params": {"_meta": {"io.modelcontextprotocol/protocolVersion": "2026-07-28", "io.modelcontextprotocol/clientInfo": {"name": "ExampleClient", "version": "1.0.0"}, "io.modelcontextprotocol/clientCapabilities": {}}, "name": "get_weather", "arguments": {"location": "New York"}}}
```